# Three waits, three chances to fail: error flow in Claude API Rust streams

Rust marks a fallible asynchronous step with `.await?`: the program waits for a result and passes any error up to its caller. Streaming with the Claude API Rust SDK involves three steps of this kind.

| Step | Expression | What it produces |
|---|---|---|
| Open | `client.messages().create_stream(params).accumulate().await?` | the stream |
| Fetch | `stream.try_next().await?` | the next event, if any remains |
| Finish | `stream.final_message().await?` | the complete message |

The first step happens once. The second repeats for every event that the program reads. The third is flexible about what precedes it. A program may await `final_message()` after a `try_next()` loop has printed the text deltas (the fragments of reply text), or it may await it straight after opening the accumulating stream when the complete message is all it needs. In the second arrangement, only two of the three expressions appear in the code.

What happens once the stream is open shapes how the surrounding code must be written. The SDK does not retry a stream after it starts. A failure halfway through a long reply therefore lands in the application, and any second attempt is the application's own decision. A program that has already printed half an answer has to choose what to do about the text on screen.

One kind of mid-stream failure has a name to look for. When the API reports an error in the middle of a stream, the SDK represents it as `anthropic::StreamError::Event`. That error has a `kind()` method, which a handler can call when it logs the failure or decides how to respond. The absence of retries applies to this error too: the SDK does not reopen the stream after it.